### Shape of the custom tool result event?

**Asker:** Claude Managed Agents, TypeScript. I need the exact fields. Can `content` be a bare string?

**Reply:** Send `content` as an array of blocks. A `user.custom_tool_result` event has three fields:

- `type`: the string `"user.custom_tool_result"`.
- `custom_tool_use_id`: the ID of the `agent.custom_tool_use` event that you are answering.
- `content`: the tool's output as blocks.

```typescript
await client.beta.sessions.events.send(session.id, {
  events: [{
    type: "user.custom_tool_result",
    custom_tool_use_id: "sevt_abc123",
    content: [{ type: "text", text: "All 42 tests passed." }],
  }],
});
```

Watch the ID field's name. `tool_use_id` belongs to `user.tool_confirmation`, the event that allows or denies a paused call, while a result uses `custom_tool_use_id`. In a live loop the value comes from `event.id`.